**A job marked complete that had actually run dry**

A localization platform translates app strings with several Claude Managed Agents threads in one session. Its dashboard turns a job green when the threads report `end_turn`, the stop reason of a finished turn. Now and then a green job refuses the next batch of strings.

The dashboard is watching the wrong level. The session was created with a budget, a cap on list cost at which work pauses. Sometimes a thread's final request both crosses the cap and completes its turn. That thread's `session.thread_status_idle` then says `stop_reason: end_turn`, yet the session as a whole reports `budget_reached` and is paused.

Thread-level reasons therefore cannot be trusted to reveal a budget pause. The dashboard should decide from the `stop_reason` on `session.status_idle`, the session-level event, and show "paused at budget" whenever it reads `budget_reached`.